**`EXTRACTION_MODEL` and `SYNTHESIS_MODEL`**

The Claude Cookbook guide "Knowledge graph construction with Claude", published March 23, 2026, defines two model constants in its Python setup:

```python
EXTRACTION_MODEL = "claude-haiku-5-5"
SYNTHESIS_MODEL = "claude-sonnet-5-5"
```

`EXTRACTION_MODEL` points to Haiku, which handles the high-volume, schema-constrained extraction, where speed and cost count for more than nuance. `SYNTHESIS_MODEL` points to Sonnet, which does entity resolution (merging different names for one entity) and summarization, tasks that require weighing conflicting evidence across documents.